An archive under `~/.claude/feedback-bundles/` holds a report that stays on your computer until you deliver it yourself, either to your Anthropic account representative or as an attachment on a support request. Known API key and token patterns are redacted before the file is written. Running `/feedback` in Claude Code produces such an archive in two situations: working through a third-party provider (Amazon Bedrock or Google Cloud's Agent Platform, for example) and having no Anthropic credentials configured.